# `report:read:billing` and `report:read:billing_invoice`

`report:read:billing` and `report:read:billing_invoice` are two separate granular OAuth scopes in `granular-scopes.md`, the reference that the partner-built Zoom plugin for Claude keeps in anthropics/knowledge-work-plugins. The first is paired with the Zoom endpoint "Get billing reports". The second is paired with "Get billing invoice reports". Both are listed in an `:admin` form and a `:master` form.

```
report:read:billing:admin
report:read:billing:master
report:read:billing_invoice:admin
report:read:billing_invoice:master
```